A Safety Case in Enterprise Frontier Safeguards (EFS) can return a 403 error when a platform that offers EFS to its customers tries to respond to it. The thing to check is who reviews the case. If the customer reviews that Safety Case from their own bucket, the platform leaves the response to the customer.